A legal operations manager at an energy company is noting that the court issued a scheduling order. The PDF is saved on his laptop, and he would like the note to point to it so that he can find it months later. The `/matter-update` skill in Anthropic's litigation-legal plugin (GitHub: anthropics/claude-for-legal) has an optional step for this, called the seed doc prompt. When an update references a document such as an order, a filing or correspondence, the skill tells Claude to ask whether there is a path to link, and its instruction on tone is "Not pushy." If he supplies one, it appears at the end of the entry in the matter's `history.md`:

```markdown
**Related doc:** [path, if provided]
```

Since the step is optional, he can log the order without a path.